An operations director, not a lawyer, has a short meeting booked with outside counsel about a draft brief that no attorney has yet read. She wants to arrive with something brief enough to use in that meeting.

When a non-lawyer has not had attorney review before filing, the brief-section-drafter skill (litigation-legal plugin, Anthropic's claude-for-legal repository) has Claude generate a 1-page summary to bring to an attorney. It covers:

- which brief section was drafted
- the tie-in to the case theory
- the authorities relied on
- unresolved `[VERIFY]`, `[UNCERTAIN]` and `[CITE NEEDED]` markers, which flag unconfirmed facts, unconfirmed law and missing cites
- what could go wrong: factual misstatement, unsupported citation, or argument outside the theory
- what to ask the attorney before filing

The skill offers this because filing binds the client on the arguments and facts asserted.